Halting the agent and closing your own view are separate actions in a Claude Managed Agents session followed through `ant beta:sessions connect` (version 1.32.0 or later of the `ant` CLI). If you only want your shell back, detach: the session continues without you, and reconnecting brings up everything in its history. The keys for that are Ctrl+C, or Ctrl+D on an empty input line. If the running agent itself should be interrupted, detaching will not do it. That takes a `user.interrupt` event, which the Esc key sends.